# Test plan: a Python helper that updates scheduled deployments

Our helper wraps the Deployments API of Claude Managed Agents (beta, header `managed-agents-2026-04-01`). A scheduled deployment starts agent sessions on a cron schedule, and the helper edits its per-run budget and async tools setting. These cases run against a test deployment through the Python SDK.

**Case 1: the budget round-trips.** The amount is in cents, so `"2000"` is a $20 cap for each run.

```python
updated_deployment = client.beta.deployments.update(
    deployment.id,
    budget={
        "type": "limit",
        "max_list_cost": {"amount": "2000", "currency": "USD"},
    },
)
print(updated_deployment.budget.max_list_cost.amount)  # 2000
```

Expected output: `2000`.

**Case 2: both async tools values are accepted.** Send `async_tools` as `{"type": "enabled"}`, then as `{"type": "disabled"}`, using an agent whose models support async tools. Leave it disabled when the test ends, since async tools can add runtime and token costs to each run. Ports of the helper use `asyncTools` in Java and PHP and `AsyncTools` in C# and Go.

**Case 3: `null` is refused.** A request with `async_tools` set to `null` should come back as a 400 error.

**Case 4: the model check fires at both points.** The API inspects the agent's models when async tools are turned on, and again when the deployment's agent is changed while they are on. Use an agent with an unsupported model for each path and expect a 400 error both times.

**Case 5: the next trigger is visible.** After the schedule fires, list the deployment runs, which record each attempt to start a session.

```python
for run in client.beta.deployment_runs.list(
    deployment_id=deployment.id,
):
    print(run.created_at, run.session_id or run.error.type)
```

If the newest line shows an error type, repeat the call with `has_error=True` and print `run.error.type` and `run.error.message`.